**I searched a Claude Managed Agents session's events for whatever triggered our Safety Case and came up empty. Bug? And can I delete the session now?**

An empty search is possible without any bug. A session's events aren't a complete record of Claude's input and output, so they might not include the content flagged in the Safety Case, which Enterprise Frontier Safeguards (beta) sends for your team to review. Read through the whole session instead of hunting for one passage, and if it has threads, list each thread's events too.

Hold off on deleting. Removing a session permanently deletes its events, and Anthropic recommends keeping the session until you've responded to the Safety Case.